Extended thinking, the reasoning Claude emits before responding, has three on/off controls in Claude Code. `Option+T` on macOS or `Alt+T` on Windows and Linux toggles it for the current session. The thinking mode toggle in `/config` sets the global default, stored as `alwaysThinkingEnabled` in `~/.claude/settings.json`. The environment variable `MAX_THINKING_TOKENS=0` disables it. Thinking can't be turned off on Opus 5.5 and later, Sonnet 5.5 and later, Haiku 5.5, or the Fable models; set the effort level to change how much they think.